**How to install the latest `ant` CLI before an admin sign-in**

Signing in to a Claude Console organization with the `org:admin` scope requires two things of a person: the admin role in that organization, and the most recent release of Anthropic's `ant` command-line tool. This guide covers the second requirement.

**Step 1: See what you have.** Run `ant --version`. Open github.com/anthropics/anthropic-cli/releases and look at the newest release. If your version is older, or the tool is missing, continue.

**Step 2: Pick one install method.**

On macOS, Linux or Windows Subsystem for Linux (WSL), the install script works:

```bash
curl -fsSL https://platform.claude.com/install/ant.sh | sh
```

Mac users who prefer Homebrew can run this instead:

```bash
brew install anthropics/tap/ant
```

Building from source is the third option, and it needs Go 1.26.11 or later:

```bash
go install github.com/anthropics/anthropic-cli/v2/cmd/ant@latest
```

**Step 3 (Go only): Make the binary reachable.** A `go install` build puts `ant` in `$(go env GOPATH)/bin`. When that directory is absent from your `PATH`, append it:

```bash
export PATH="$PATH:$(go env GOPATH)/bin"
```

**Step 4 (Windows only): Keep sign-in and code together.** Windows users can run the curl command from inside WSL. After signing in with the CLI there, run your programs inside WSL as well, because that is how your code finds the sign-in.

Once `ant --version` matches the newest release, the CLI is ready for a sign-in with the `org:admin` scope.